A Grid's ID is the Slack org ID of an Enterprise Grid, Slack's grouping of several workspaces under one company, and it starts with `E`. In the Claude Tag API (beta, Claude Enterprise organizations only), a channel shared with a whole Grid can be stored under this ID instead of a workspace's ID. Such a channel shows it in `slack.workspace_id`. Passing the Grid's ID as `slack_workspace_id` to List Slack Channels returns those channels.